The advisor consultation sequence in Claude Managed Agents (beta), produced when the primary thread asks the advisor model for guidance, typically runs as follows:

1. `session.thread_created`
2. `session.thread_status_running`
3. `agent.thread_message_received`, holding the advice
4. `session.thread_status_idle` with `stop_reason: end_turn`
5. `session.thread_status_terminated`

This order is the usual one and not a promise. The advice is not guaranteed to arrive ahead of the idle and terminated events.